# Timeline of an MCP server build under the mcp-builder skill

The mcp-builder skill in Anthropic's anthropics/skills GitHub repository divides the creation of an MCP (Model Context Protocol) server into four phases. Its reference library is loaded as needed, and each group of documents is tied to a point in the sequence.

**At the start.** Claude loads the core MCP documentation first. This consists of the protocol sitemap at `https://modelcontextprotocol.io/sitemap.xml` and the skill's MCP Best Practices guide.

**Phase 1, Deep Research and Planning.** SDK documentation is loaded during this phase or the next one.

**Phase 2, Implementation.** The language-specific implementation guides come in here. After setting up the project structure, Claude writes the core infrastructure that the tools share: an authenticated API client, error handling helpers, JSON/Markdown response formatting and support for pagination. The tools themselves follow.

**Phase 3, Review and Test.** The code is reviewed on four points. It should contain no duplicated code, which the skill calls the DRY principle. Error handling should be consistent, type coverage should be full, and tool descriptions should be clear. Building and testing belong to the same phase.

**Phase 4, Create Evaluations.** With the server implemented, Claude loads the Evaluation Guide. This phase tests whether LLMs can effectively use the server to answer realistic, complex questions. Claude first inspects the tools by listing them and understanding their capabilities. It next explores the available content, using only read-only operations. It then generates 10 complex, realistic questions, and finally verifies the answers by solving each question itself.